**`resource` as sent by an identity provider**

In Enterprise Managed Auth for Claude connectors (Team and Enterprise plans), the `resource` claim names the MCP server an access token is for. When the customer's identity provider issues the identity assertion, the signed JWT Claude presents to the authorization server, the claim can arrive as an array or as a value that the administrator entered. Two duties follow for the connector developer: name the correct `resource` in the setup documentation, and notify administrators before the authorization server begins checking the claim.